**Wildcard read-deny rules in the Claude Code macOS sandbox**

Wildcard read-deny rules are sandbox rules that block reads by pattern, such as `**/.env`. Claude Code 2.1.236, released on August 19, 2026, changed them in three ways on macOS. They took precedence even inside allowed read regions. They covered the contents of any directory that the pattern matches. They also could no longer be bypassed by renaming the denied file.